**One Claude Code mod test for the terminal and the Desktop app**

When a mod's pane has to work in the terminal and in the Desktop app, two separate tests aren't needed. One TypeScript test can mount the pane once per app, run its presses and checks, unmount, and go on to the next app. The value that changes between passes is `surface`, which tells `$.ui.mount` which app to draw for: `'terminal'` first and `'desktop'` second in this loop.

```typescript
for (const surface of ['terminal', 'desktop'] as const) {
  const ui = await $.ui.mount({
    plugin: 'hello-tabs',
    component: 'Pane',
    requestId: 'hello-tabs',
    viewport: { columns: 100, rows: 30 },
    props: {
      title: 'Hello tabs',
      isFocused: true,
      bodyColumns: 60,
      placement: 'inline',
      scroll: { offset: 0, bodyRows: 10 },
      view: {},
    },
    surface,
  })
  await ui.press({ key: 'tab-two' })
  expect(await ui.find({ type: 'Text', text: /^Count: \d+$/ })).toBeDefined()
  await ui.unmount()
}
```